**Booking sports fields through Microsoft Foundry (hosted on Azure)**

Volunteers who run an amateur football league reserve pitches on several council booking sites, one form at a time. The developer of their league app wants Claude to check open slots and complete the forms, and the app's Claude access is Microsoft Foundry (hosted on Azure).

Filling in forms calls for the browser use tool, which lets Claude work with a page through its structure and through screenshots, in a browser the app runs. On Azure-hosted Foundry it is available through the Messages API for seven models: Claude Opus 5.5, Claude Opus 5, Claude Opus 4.8, Claude Sonnet 5.6, Claude Sonnet 5.5, Claude Sonnet 5 and Claude Haiku 5.5.

The request uses one of these and carries this nameless entry in `tools`:

```json
{"type": "browser_toolset_20260801"}
```

Claude acts on live pages, so a submitted booking can take real effect.